**One slow remote MCP server. Longer timeout for just that one in Claude Desktop on 3P?**

Add `toolTimeoutSec` to that server's remote entry in `managedMcpServers`. The integer is the maximum number of seconds Claude waits for a single tool call to that server, and for Claude's calls to it, it takes the place of `mcpToolTimeoutSec`, the general MCP tool call timeout.

```json
"toolTimeoutSec": 900
```

Only whole numbers from 5 to 3600 are accepted. Any other value, such as 2, 7200 or 30.5, is ignored. If you leave the field empty, the MCP tool call timeout applies to this server. Keep in mind that progress messages from the server do not extend the limit.